**A partner company sent us saved Claude Fable 5.2 conversations, thinking blocks included. Will continuing them on our API account pick up the earlier reasoning?**

Only if your account is linked to the one that produced them. The API drops Claude Fable 5.2 thinking blocks that came from another account, so continuing those conversations through an unrelated account leaves the model without that reasoning, even though the blocks are present in your saved data.

To keep the reasoning, replay each stored conversation through the account that originally generated it, or through an account linked to that one. If your archive mixes conversations from several accounts, record which account produced each and route replays accordingly. Claude Mythos 5.2 thinking blocks follow the same rule.